No client-side cleanup is needed to get a shorter prompt from a summarized conversation on the Claude Messages API. An application can resend its full, untouched history, and the API drops the summarized portion on its own. This approach is also the one that is always safe when async tools are in use, as a call might not have finished where the summary falls. It works because the API ignores every content block that precedes the `compaction` block, the summary returned by threshold compaction (`compact_20260112`, beta `compact-2026-01-12`).